**Q: I've only hooked up one tool so far. Can Anthropic's enterprise-search plugin do anything with that?**

A: Yes. If only one source is connected, the plugin's search skill tells Claude to still provide useful results from that source. A source is a tool connected over MCP, such as your chat platform, email or cloud storage. Having no sources at all is a different case: the skill then has Claude explain that you need to connect at least one source and point you to your MCP settings. The plugin's README says any combination of sources can be connected, and that "The more you connect, the more complete your answers."